**First day at a company that manages its AI tools centrally**

Priyanka has just joined a logistics company as a data engineer. An old wiki page tells new hires to copy the company's Claude Code settings by hand and to point the tool at the right provider themselves. Her company's organization is managed in Anthropic's Enterprise Admin Console, and that gives her a shorter route.

Claude Code 2.1.330, released on November 20, 2026, added sign-in to organizations managed in the Enterprise Admin Console. She checks her version and signs in:

```
claude --version
claude auth login
```

After `claude auth login`, Claude Code applies the organization's settings and uses the organization's cloud provider or gateway. Both the configuration and the route for requests come from the organization she signed in to. This sign-in concerns organizations managed in that console.